**Which sessions count as "remote" in the Claude Compliance API?**

*Our Claude Tag sessions run on a self-hosted runner pool, so I figured they'd be local. Where should I look?*

Use the remote session endpoints. They return transcripts of Cowork sessions started on claude.ai web or mobile and of Claude Tag sessions started in Slack. Remote sessions run in the cloud in Anthropic-managed environments, but Claude Tag sessions can also run on a self-hosted runner pool like yours. Sessions in the new projects experience are remote sessions as well, wherever they run. Local sessions are a separate category, covering sessions on users' machines. Both sets of session endpoints serve Claude Enterprise data only.